**Why a Sentry autofix session can stall without a pull request**

When a new Sentry error starts a fix but no pull request ever appears, one documented cause is a permission prompt with nobody to answer it. The Sentry autofix quickstart for Claude Managed Agents, found at `managed-agents/sentry-autofix` in the `anthropics/claude-quickstarts` repository, runs its webhook-started sessions unattended. A tool whose permission has drifted to asking for approval leaves the session parked indefinitely from the fix's point of view, and the pull request is never opened. The setting responsible is `always_ask`.